**Two causes, one error: missing secret or outdated worker**

A per-session sandbox starts, its worker quits with an error, and no tool call ever runs. In self-hosted Claude Managed Agents (beta), this happens when the worker has no environment key and no usable work item secret, the credential issued for the session. It also happens when the worker predates support for running on the secret alone: `ant` CLI 1.32.0, Python SDK 1.5.0, TypeScript SDK 0.125.0, or Go SDK 1.72.0. Check the version and check that `ANTHROPIC_WORK_SECRET` arrives. The message names the environment key, but that key should stay out of the sandbox.